Having once uploaded a packaged procedure for a production service, a developer at an elevator maintenance firm begins scripting a similar upload so that Claude Code will know the firm's database migration checklist.

No upload step exists for that product. The earlier service ran on the Claude API, where custom Agent Skills (folders of instructions and resources) are created and uploaded through the `/v1/skills` endpoints. Claude Code reads custom Skills straight from the filesystem instead. The developer creates `.claude/skills/db-migrations/SKILL.md` in the project:

```markdown
---
name: db-migrations
description: Checklist for writing and reviewing database migrations. Use when adding or changing tables.
---

# Database Migrations

## Instructions
Write a rollback step for every migration.
```

With the directory in place, Claude Code discovers the Skill and uses it automatically when relevant. A copy meant for personal use would go in `~/.claude/skills/` instead.